**Six wrong assumptions about Sign in with Claude apps**

Each claim below concerns an OAuth app created in the Claude Console for Sign in with Claude, a Beta Service. Proving a domain means adding a DNS TXT record that shows you control it.

**"Every domain in the app has to be proven before publishing."** Only the homepage's domain does. A redirect URI, the address that the browser returns to after sign-in, can sit elsewhere, for example with an authentication vendor.

**"Every app waits for Anthropic's approval."** When Anthropic invoices your organization, the app goes live the moment you publish it, and its changes aren't reviewed.

**"Linked billing replaces the sign-in rules."** An app that offers Linked billing too follows that feature's steps for testing and publishing. The sign-in rules remain in force.

**"Touching the redirect URIs of a live app always triggers a review."** Removing URIs, changing their order, or adding one on `localhost`, `127.0.0.1`, or `[::1]` triggers none and asks for no proven domain. If a review is already running, though, even these edits need the homepage on a proven domain.

**"No change can go to review without a proven homepage."** That requirement has one exception: a change that does nothing except remove the homepage or the logo. Removing the homepage's hostname still limits sign-in to test users.

**"Deleting a test user cuts off their tokens."** An address removed from the **Test users** list may leave tokens in your app that work until they expire.